**Monitoring and dispatching parallel background sessions in Claude Code**

Keeping track of several Claude Code background sessions that run in parallel, and dispatching new ones, happens in agent view. You open it with `claude agents`, which has to be done from an interactive terminal. If only the sessions started under one directory matter, pass that directory to `--cwd`:

```bash
claude agents --cwd <path>
```